**"Auto-updates" in Organization settings**

"Auto-updates" is a Claude Desktop control in Organization settings > Capabilities (beta) that owners on the Enterprise plan can turn off. With it off, Claude Desktop stops checking for updates and stops downloading them. Two paths remain open: users can still update from the app menu, and an update that was already downloaded still installs. The setting needs Claude Desktop 4.29.0 or later.